**Where CRC calls go and where they are defined**

Two addresses matter when working with the Zoom Conference Room Connector (CRC) API: one serves as the base for requests, and the other holds the canonical endpoint definitions. The Zoom plugin's `crc.md` reference, in Anthropic's knowledge-work-plugins repository, names both. For the base URL it gives `https://api.zoom.us/v2`. For the canonical definitions it points to an OpenAPI JSON file on the Zoom API Hub:

```
https://developers.zoom.us/api-hub/crc/methods/endpoints.json
```